**Troubleshooting: the iOS Simulator pane stays closed in Claude Code Desktop**

*Applies to:* the iOS Simulator pane, a public beta feature of Claude Code Desktop on macOS for Pro, Max, Ultra, Team, and Enterprise plans. The pane streams your app from Apple's iOS Simulator beside the conversation.

*Symptom:* Claude runs the app, but the pane doesn't appear, although it normally opens automatically when Claude builds, installs, launches, or checks an app in a simulator.

*Possible causes:* Claude may not have recognized that you wanted the app run or tested, or the simulator tooling may be missing.

*Checks:*

1. **Reword the request.** Say outright what you want done and where:

   ```text
   run the app in the iOS Simulator and tap through the signup flow
   ```

2. **Verify Apple's tooling.** Claude Desktop doesn't include it, so confirm that both Xcode and the iOS simulators are installed. Confirm too that the Xcode in use is a recommended version, meaning Xcode 26.x or Xcode 27. With several installs on one Mac, the pane uses whichever one `xcode-select` points at, and this command prints it:

   ```bash
   xcode-select -p
   ```

3. **Check the app version.** The pane needs Claude Desktop v1.24012.0 or later. Choose **Claude > Check for Updates…** and restart the app afterward.

4. **Consider your organization.** Where an organization manages Claude Code, a policy may have disabled the simulator tools, which can keep the pane from opening.

*When the pane is unavailable altogether:* it isn't offered in Enterprise organizations with a HIPAA configuration enabled, or to anyone using a third-party provider.